A language-tutoring startup keeps its lesson openers as reusable prompts on a Model Context Protocol (MCP) server. One engineer has been copying their text into Claude API requests by hand, and the copies drift from the originals. The Anthropic Python SDK offers a client-side helper for this: `mcp_message`, from `anthropic.lib.tools.mcp`, turns an MCP prompt message into Claude API message format. It comes with the `mcp` extra, which needs Python 3.10 or later. With `mcp_client` as an initialized MCP `ClientSession` and `client` as an `AsyncAnthropic()` instance, she fetches the prompt by name and converts each message:

```python
from anthropic.lib.tools.mcp import mcp_message

prompt = await mcp_client.get_prompt(name="my-prompt")
response = await client.beta.messages.create(
    model="claude-opus-5-6",
    max_tokens=1024,
    messages=[mcp_message(message) for message in prompt.messages],
)
```

The converted list goes straight into the `messages` parameter of `client.beta.messages.create`.